**Walk me through killing background workflow work on self-hosted Claude Managed Agents. I don't have any IDs yet.**

It takes two calls to the server's `sched` command. First list the open dynamic workflow runs (beta), which gives you the session ID and run ID:

```bash
cma-server sched -config /etc/cma-server/config.yaml runs
```

Then repeat the command with an ending instruction in place of `runs`:

```bash
# one run
cma-server sched -config /etc/cma-server/config.yaml end-run <session-id> <run-id>
# every run of the session
cma-server sched -config /etc/cma-server/config.yaml end-run <session-id> --all
```

Execute these inside the server, through `kubectl exec` on Kubernetes or `docker compose exec` on Docker Compose, using the binary's full path. An ended run can't be resumed, and the session's agent can still start another one.